Can bucket setup for the Enterprise Frontier Safeguards (EFS) beta on Claude Platform be done without ever opening the Claude Console? Not entirely, since the Console is where the setup file is obtained. The other work of registering your customer-owned bucket, activating it, and attaching it can be handled through API calls, using the Admin API.